A learner who wants a thorough grasp of the basic AI Fluency concepts will find only light coverage of them in the Claude Academy course "AI Fluency for small businesses." For that deeper understanding, the advice is to take another Anthropic course before starting the small business one. The course to complete beforehand is "AI Fluency: Framework & Foundations."